**Q: A classmate told me that essay mode and flashcard mode in the law-student plugin's session skill both run off the same underlying skill. Is that so?**

No, they load different skills. In the `session` skill of Anthropic's claude-for-legal law-student plugin, the `--essay` flag loads `bar-prep-questions`, runs N essay prompts (N being the number you requested) and grades them by the essay-mode rubric. The `--flashcards` flag loads the `flashcards` skill instead and runs N cards in `--drill` mode.

```
/law-student:session Contracts 5 --essay
/law-student:session Contracts 5 --flashcards
```

The first command gives five graded essay prompts, and the second gives five drilled cards.